**Why not just default everything to the most capable Claude model?**

*My instinct is to start at the top with Fable and stop thinking about it.*

Anthropic's recommendation runs the other way: for most workloads, begin with Claude Opus 5.6 (`claude-opus-5-6`). Claude Fable 5.2 (`claude-fable-5-2`) is the step up, and three situations call for it. The task demands hard reasoning, the work is agentic and long-horizon, or your evals (your own quality tests) still fall short after you have run Claude Opus 5.6 at higher effort. If none of these describes your project, Opus 5.6 is the place to start.

One check comes before either choice: an organization that uses zero data retention should review the data retention requirements for these two models.